Step 0, caching health, opens an eval-driven cost-reduction search for a Claude app and recurs throughout it. The prompt cache is checked before anything else and verified again after every lever change, such as a different model or effort level. Caching is handled this way because it is configuration, not one of the levers that the search explores. Its health gates the accuracy of every later cost measurement, and its dominant failure mode is silent invalidation.